**Token exchange ingress rule (Claude Tag, Google Cloud identity)**

The token exchange ingress rule is a VPC Service Controls rule that lets Claude reach `sts.googleapis.com` when a perimeter restricts that API in the workload identity pool's project. Claude Tag's Google Cloud identity connection uses the call to trade a short-lived identity token for Google credentials. Google requires this rule to allow any identity (`ANY_IDENTITY`), which means anyone can send a token to any workload identity pool in the project. Acceptance remains with each pool's provider, which decides which tokens get through.